After his company tightened its model rules, a DevOps engineer finds that his usual launch command for Claude Code quits with an error. A coworker who named the same advisor model in her settings starts up normally, only without the advisor.

The `availableModels` allowlist, which administrators set in managed or policy settings, covers the advisor model, and the outcome depends on where that model was named. A blocked `advisorModel` setting disables the advisor for the session, which explains the coworker's case. A blocked `--advisor` flag makes Claude Code exit with an error at launch, which explains his. Background sessions are the exception: with a blocked `--advisor` flag, a background session starts without the advisor instead of exiting. He can launch again by dropping the flag or naming an advisor model that the list permits.